An on-call engineer named Aiko sees a Rust service pass its startup check and then fail on every call to the Claude API. The check only confirms that the Anthropic Rust SDK's `build` method returned no error, and the new container lacks `ANTHROPIC_ORGANIZATION_ID`.

This behavior is expected. With `ANTHROPIC_API_KEY` and `ANTHROPIC_AUTH_TOKEN` unset, `build` searches the profile named by `ANTHROPIC_PROFILE`, a workload identity from environment variables, and the active profile. An unusable `ANTHROPIC_PROFILE` profile makes `build` return `ConfigError::Credentials`. Other search problems, such as missing workload identity variables when there is no active profile, do not make `build` fail. The requests that need a token fail instead.

A successful `build` therefore does not prove that a credential was found. Aiko confirms that `ANTHROPIC_FEDERATION_RULE_ID`, `ANTHROPIC_ORGANIZATION_ID` and either `ANTHROPIC_IDENTITY_TOKEN_FILE` or `ANTHROPIC_IDENTITY_TOKEN` are set, then redeploys.